**Q: My key already reads the Activity Feed with `read:compliance_activities`, so it can pull current Security posture results too, right?**

Not with that scope alone. The Compliance API exposes the claude.ai Security posture page in two places, and each takes a Compliance Access Key with its own matching scope:

| What you read | Accepted scopes |
| --- | --- |
| Security posture activities in the Activity Feed (changes over time) | `read:compliance_activities` or `read:org_audit` |
| Security posture current-results endpoint | `read:compliance_org_data` or `read:org_audit` |

Your key covers the first row only. To call the results endpoint, use a key holding `read:compliance_org_data` or `read:org_audit`. The `read:org_audit` scope appears in both rows, so it satisfies the scope requirement for the feed and the endpoint alike.